# Connected or Not: How Claude for Law School Clinics Changes with Its Data Sources

What the `legal-clinic` plugin in Anthropic's claude-for-legal repository can do for a clinic depends partly on which outside services are connected. The table compares three areas.

| Area | With a connection | Without that connection |
|---|---|---|
| Citations | Retrieved through CourtListener or Descrybe; tagged with the source and traceable | Drawn from the model's knowledge or web search; tagged `[verify]` or `[verify-pinpoint]` |
| Document management, launch trackers, eDiscovery, case management, regulatory feeds | The relevant features use an MCP server if the environment has one | File upload and manual workflows |
| Clio | A connector would let `/client-intake` and `/status` pull case data directly | File upload, where the plugin starts |

The rows differ in status. CourtListener and Descrybe are the plugin's legal research connectors. The first covers Free Law Project's U.S. court opinions and PACER dockets, and the second handles primary-law search, citation lookup and verification of quoted language. The plugin tiers citations this way so that checking effort goes where it matters, and any citation tagged `[verify]` or `[verify-pinpoint]` should be compared with a primary source before anyone relies on it.

The integrations in the second row are referenced by some features but are not bundled. They depend on an MCP server, a component that links the plugin to an outside system, being present in the user's environment.

Clio, in the third row, is only an optional future integration. The plugin's README notes it and says that 120+ law schools use Clio for case management.